**Q: I shrink my screenshots before sending them to Claude's Computer Use API. The click coordinates it returns are already in my real screen's pixels, right?**

No. Claude returns them in the display resolution you specified, so your code has to convert them before clicking. Anthropic's May 13, 2026 guide "Best practices for computer and browser use with Claude", which covers the Claude 4.6 family and Opus 4.7, gives this conversion:

```python
# Your screen is screen_w x screen_h
# You sent a screenshot resized to display_w x display_h
scale_x = screen_w / display_w
scale_y = screen_h / display_h

screen_x = int(api_returned_x * scale_x)
screen_y = int(api_returned_y * scale_y)
```

If you forget this step, every click is consistently offset. The same thing happens when `display_width_px` and `display_height_px`, the display dimensions you declare to the API, don't match the actual dimensions of the image you sent.